When a C# program's call to the Claude API fails with 401, a missing credential is one cause to check, since that is the error the API returns to an Anthropic C# SDK client without one. Empty `ApiKey` and `AuthToken` properties do not prove that the credential is missing: a CLI sign-in or Workload Identity Federation can provide it. Which source is used is settled by the SDK's credential precedence.